**Worked Example: From Webhook to S3 Object**

In the partner-built Zoom plugin for Claude (anthropics/knowledge-work-plugins), the Recording Download Pipeline runs from Zoom cloud recording, through a webhook handler, to your own storage such as S3 or GCS. The `webhooks` skill covers receiving recording events, and `zoom-rest-api` covers downloading the files. Suppose a meeting titled "Q3 Planning: Budget" finishes recording.

**The handler.** It destructures the request body, acts only on `recording.completed`, processes every file and replies with HTTP 200:

```javascript
app.post('/webhook', async (req, res) => {
  const { event, payload } = req.body;
  if (event === 'recording.completed') {
    const { uuid, recording_files, host_email, topic } = payload.object;
    for (const file of recording_files) {
      await uploadToS3(file, uuid, topic);
    }
  }
  res.status(200).send();
});
```

**The key.** Inside `uploadToS3`, the expression `topic.replace(/[^a-zA-Z0-9]/g, '_').substring(0, 50)` replaces every character other than an ASCII letter or digit with an underscore and keeps at most 50 characters. The title becomes `Q3_Planning__Budget`, which fills `safeTopic` in the pattern `recordings/${meetingUuid}/${safeTopic}_${file.file_type}.${file.file_extension}`. The plugin's GCS example builds its paths identically.

**The upload.** An `S3Client` from `@aws-sdk/client-s3` (`s3` below) and the `Upload` class from `@aws-sdk/lib-storage` send the download stream, `response.data`, using multipart upload for large files:

```javascript
const upload = new Upload({
  client: s3,
  params: {
    Bucket: 'your-recordings-bucket',
    Key: key,
    Body: response.data,
    ContentType: getContentType(file.file_extension),
    Metadata: {
      'meeting-uuid': meetingUuid,
      'file-type': file.file_type,
      'recording-start': file.recording_start
    }
  }
});
await upload.done();
```

The content type comes from the file extension, and the three metadata keys record the meeting, the file type and the recording's start.